Fitch Solutions is a plugin listed in the Claude marketplace under the tagline "Fitch credit intelligence, inside your AI workflow." Its listing names three bodies of content that it makes available: credit research and data from Fitch Ratings, intelligence from CreditSights, and country and sector risk analysis from BMI. According to the listing, all three are reached through a single, governed connection that uses MCP, the Model Context Protocol.